# Troubleshooting a renewal risk audit in Claude Cowork

A renewal risk audit rates accounts renewing in the next 90 days as red, yellow, or green. Four common problems have specific fixes in Claude Cowork.

**The audit's numbers disagree with the forecast.**
Check where the figures came from. Renewal date, ARR (annual recurring revenue), and owner should be taken from Salesforce, the authoritative source, so that audit and forecast line up. The Salesforce connector brings in the renewal book, ARR, owner, and any logged exec commitments directly from the CRM.

**"Yellow" in the audit differs from "yellow" on the forecast call.**
Give Cowork the team's definitions. Turn the renewal folder into a Cowork project so that the scoring rubric and exec-commitment tracker stay attached, then drop the team's red/yellow/green definitions into it.

**Leadership keeps opening last week's spreadsheet.**
Spreadsheets are snapshots. Ask Cowork to publish the table as an artifact, which gives leaders one link with filters such as segment, owner, and risk:

```
Publish that renewal-risk table as an artifact for sales leadership, filterable by segment and owner.
```

**Scores are out of date by the Monday forecast call.**
Risk moves from week to week, so schedule the audit. Either type `/schedule` in the prompt or open Scheduled in the Cowork sidebar:

```
/schedule Every Monday at 7am, rerun the renewal risk audit on the current 90-day book, refresh the artifact, and DM me any account that moved to red since last week.
```

The scheduled task rescores the book, refreshes the artifact, and sends a direct message about accounts that are newly red.